Two minutes and 90 seconds are the timeouts used while shutting down the new release in a Kubernetes redeploy of self-hosted Claude Managed Agents. The shorter one, `--timeout=90s`, covers the server pods in the `cma-server` namespace after the server Deployment is scaled to `--replicas=0`. The longer one, `--timeout=2m`, comes earlier and repeats for each environment. There `kubectl wait --for=delete` watches the running dispatcher pods, and pods labeled `anthropic.com/role=sandbox` are deleted afterward. The Deployment scaled to `--replicas=0` at the start of that per-environment step is `cma-dispatcher`.